The tier spend cap and the admin-set spend limit are the two monthly spending stops on Claude Platform on AWS, and each has its own error. Reaching the spend cap of the organization's usage tier makes API requests fail with HTTP 429. Reaching an organization or workspace spend limit that an admin configured makes them fail with HTTP 400. Either block ends at 00:00 UTC on the first day of the next month. The cap clears earlier if the organization moves to a higher tier, and a self-set limit clears earlier if it is raised or removed.